**Q: I ran `claude auth login` and got "Login successful." So I'm on my company's Claude Code settings now, right?**

No. That message means you picked a different account in the browser, not the organization that your company manages from the Enterprise Admin Console. When the organization sign-in works, the terminal prints "Signed in to the organization".

To fix it, run the command again and select your organization's name this time:

```text
claude auth login
```

Read the whole output after the second attempt. If it prints "Signed in to the organization" but also says that the settings won't apply on this computer, send that message to your administrator.